**Anatomy of a bare one-off Claude Code command**

```bash
claude --bare -p "Summarize README.md" --allowedTools "Read"
```

Each part of this Claude Code command has a job. `--bare` selects bare mode, which skips configuration auto-discovery for a faster start. `-p` runs the prompt non-interactively. `--allowedTools "Read"` pre-approves the Read tool, which lets the call complete without a permission prompt. Set `ANTHROPIC_API_KEY` beforehand, as bare mode doesn't use your subscription login.